**Telling users why their message was blocked**

A person whose post is rejected should be able to understand what triggered the rejection and how to reword it acceptably. For moderation systems built on the Claude API, giving that clear and constructive feedback is a production best practice, and it applies both to blocked user input and to flagged responses. The text can come from Claude itself: define a slot for the reasoning in the JSON format that the moderation prompt requests. Anthropic's example prompts name that slot `explanation`:

```
{
  "violation": <Boolean field denoting whether the message should be moderated>,
  "categories": [Comma-separated list of violated categories],
  "explanation": [Optional. Only include if there is a violation.]
}
```